**Q: I work in investor relations at a private-markets firm and I've barely touched Claude. I assumed Anthropic's "Claude for Investing Teams" webinar was only for deal people who already use it heavily. Is that so?**

No, on both counts. The on-demand webinar names four audiences at private-markets firms: deal teams, analysts, portfolio operations and IR (investor relations) professionals, so your role is on the list. It also addresses two levels of experience, people who are just getting started with Claude and people who want to scale it across their team. Anthropic says attendees will leave with "a concrete picture of what works and where to begin." Reporting and LP (limited partner) communications is among the use cases covered.